**I'm writing my own parser for streamed Claude Messages API responses. In what order do the events arrive, and where does the stop reason show up?**

Every stream of server-sent events follows four stages:

1. `message_start` opens it with a `Message` object whose `content` is empty.
2. The content blocks follow. Each one begins with `content_block_start`, continues with at least one `content_block_delta`, and ends with `content_block_stop`.
3. One or more `message_delta` events report top-level changes to the final `Message`.
4. `message_stop` closes the stream.

The stop reason is one of those top-level changes. In a short text stream it is `null` in `message_start` and then arrives like this:

```sse
event: message_delta
data: {"type": "message_delta", "delta": {"stop_reason": "end_turn", "stop_sequence":null}, "usage": {"output_tokens": 15}}
```